Running several web queries in parallel, using network commands such as `curl`, and stopping Claude at once with a single ESC press in Auto-accept mode all came to Claude Code in version 0.2.70. Searching the web came later. The release that added it, and that made `/status` the place for system and account status, was version 0.2.105.